**Q: We call Claude through `AnthropicVertex` on Google Cloud. I figured I'd query the Models API to see what's available in our region and what's being retired soon. Is that the right approach?**

No. Claude Models on Google Cloud (Google managed), the offering that Google operates as part of Google Cloud's Agent Platform and that the Python `AnthropicVertex` client calls, doesn't support the Models API.

Look it up in Google Cloud's documentation instead. The page titled "Anthropic Claude models on Agent Platform" tells you which Claude models are offered in each region, and it gives their retirement dates:

https://docs.cloud.google.com/gemini-enterprise-agent-platform/models/partner-models/claude

That page also has the steps for setting up a Google Cloud project that can use Agent Platform.